To estimate how heavy each scanned page is, the developer of a choir-newsletter archive has been dividing total pixels by a guessed constant. Claude's own measure is the visual token, and the count has an exact formula: `⌈width / 28⌉ × ⌈height / 28⌉`. One token covers a 28×28 pixel patch. Width and height are each divided by 28 and rounded up separately, before multiplying, so a partial patch at an edge counts as a whole one.

```python
import math

def count_image_tokens(width: int, height: int) -> int:
    return math.ceil(width / 28) * math.ceil(height / 28)

count_image_tokens(1075, 1520)  # 2145
```

This Python call uses her actual scans, A4 pages at 130 DPI. The 1,075 px width needs 39 patches and the 1,520 px height needs 55, giving 39 × 55 = 2,145. Comparing that with the model's budget (1,568 tokens on the standard tier, 4,784 on the high-resolution tier) shows whether Claude will resize the page.